**Missing "EFS eligible" and "Configure" in the Claude Console**

*My teammate described an **EFS eligible** control and a **Configure** option on the **Programs** page. I see neither one in my Claude Console. Are these the same problem?*

They have separate checks. For **EFS eligible**, confirm that you hold the Organization Admin role and that your organization has accepted the terms for Enterprise Frontier Safeguards (EFS). If you have the role and the terms are accepted but the control still doesn't appear, ask your Anthropic account team.

For **Configure** on the **Programs** page, the thing to check is your access to EFS. These checks apply when you offer EFS to your own customers, so work through each missing control using its own check.